**`ANTHROPIC_API_KEY` and the Python client**

`ANTHROPIC_API_KEY` is the environment variable from which the Anthropic Python SDK's client reads the Claude API key. With the variable set, constructing the client takes no arguments:

```python
import anthropic

# Reads ANTHROPIC_API_KEY from the environment.
client = anthropic.Anthropic()
```

The resulting `client` object then sends Messages API requests through `client.messages.create`, including requests that pass a `tools` array for tool use.